A script that needs to collect Claude's response, with no terminal window appearing, shouldn't rely on a Claude Code deep link. Even when triggered from the shell through `open`, `xdg-open`, or `Start-Process`, a `claude-cli://` URL launches a new terminal window, and its prompt stays unsent until a person presses Enter. For scripted runs whose output you capture, the Claude Code feature to use is non-interactive mode.